**Q: In `onUserNetworkStatusChanged` for the Zoom Meeting SDK on Windows, `uplink` being true means the user is sending, correct? And what else gets passed in?**

Correct: `uplink` is true for sending and false for receiving. This `IMeetingServiceEvent` callback delivers network quality updates for all users in a meeting. The service quality example in the Zoom plugin for Claude (Anthropic's `knowledge-work-plugins` repository) shows four parameters:

```cpp
void onUserNetworkStatusChanged(
    MeetingComponentType type,    // What type: audio, video, or share
    ConnectionQuality level,       // Quality level
    unsigned int userId,           // Which user
    bool uplink                    // true=sending, false=receiving
) override
```

The `type` parameter says whether the update is about audio, video or share, `level` carries the quality, and `userId` names the user. The example turns the last flag into a log label with `(uplink ? "send" : "receive")`.